**Bash and Code Mode permission checks in Claude Code 2.1.326**

Bash permission checks, which decide whether Claude Code may run a shell command without approval, became stricter in version 2.1.326, released November 16, 2026. After the update, some commands prompted the user before running, and in settings where nobody was available to respond, those commands were refused. The same release tightened permission checks in Code Mode, where a larger set of sandboxed commands began either asking or being refused.